**Is interleaved thinking its own toggle, separate from adaptive thinking? I'm comparing the Messages API with Managed Agents.**

It isn't a standalone feature. Interleaved thinking, meaning Claude's reasoning between tool calls, is one part of adaptive thinking. The two products treat it differently:

- **Messages API:** on by default, as part of adaptive thinking.
- **Managed Agents:** always on, since Managed Agents sets adaptive thinking itself.

With a model like Claude Opus 5.6, then, the Messages API gives it to you as the default, while Managed Agents makes the choice for you. Two older models work another way: Claude Opus 4.5 and Claude Haiku 4.5 interleave only when you pair the deprecated extended thinking with the `interleaved-thinking-2025-05-14` beta.